Halfway through building a bakery's ordering site, freelance developer Luis asks Claude Code to fix a checkout bug and gets a failure instead of an answer. He starts rewording his request, suspecting he asked something badly.

What he saw, on the Anthropic API, was this message:

```text
API Error: 500 Internal server error. This is a server-side issue, usually temporary — try again in a moment. If it persists, check https://status.claude.com.
```

In Claude Code, `API Error: 500 Internal server error` means the request failed with a 5xx server error. The message describes the problem as server-side and usually temporary, so rewording is the wrong first step. Luis can check status.claude.com for an active incident, wait a minute, and send the message again. On other providers, the last sentence names a different place to check service health.